**Handling large outputs from a TypeScript MCP server**

Large outputs from a Model Context Protocol (MCP) server call for three measures. Results are paginated where that applies, result sets that could be large come with filtering options, and big responses are checked against a constant named `CHARACTER_LIMIT` and truncated with a clear message. The three appear under "Code Quality" in the checklist of the Node/TypeScript MCP Server Implementation Guide, a reference in Anthropic's mcp-builder skill. It documents v1 of the TypeScript SDK, `@modelcontextprotocol/sdk`, while new servers should use the v2 guide.